`workflows: {"type": "disabled"}` turns dynamic workflows off for a Claude Managed Agents (beta) agent when sent in an `agents.update()`. The feature remains off until a later update turns it back on. In JSON, for an agent with a `multiagent_20261001` block:

```json
{
  "multiagent": {
    "type": "multiagent_20261001",
    "workflows": {"type": "disabled"}
  }
}
```

`workflows: null` is not a substitute. A `null` restores a member's default, and `workflows` defaults to enabled.